# Two generations of Voyage AI models and how they line up

Voyage AI by MongoDB, an embeddings provider, groups its text embedding models into a latest and a previous generation. Five models make up the latest: `voyage-4-large`, `voyage-4`, `voyage-4-lite`, `voyage-code-4`, and `voyage-4-nano`. Every one of them has a 32,000-token context length.

Four of the five have a named predecessor, and the version numbers do not move in step. The large model went from 3 to 4, with `voyage-3-large` preceding `voyage-4-large`. The code model did the same, from `voyage-code-3` to `voyage-code-4`. The other two came from 3.5: `voyage-3.5` is the previous generation of `voyage-4`, and `voyage-3.5-lite` is the previous generation of `voyage-4-lite`.

Rerankers, the models that order documents by relevance to a query, are numbered separately. `rerank-2.5` came before `rerank-3`, and `rerank-2.5-lite` came before `rerank-3-lite`.

The fifth text model, `voyage-4-nano`, stands apart in how it is delivered. Its weights are open and licensed under Apache 2.0. Developers fetch it from Hugging Face and operate it themselves, and it is unavailable through the Atlas Embedding and Reranking API. A team reading down the list of latest-generation names should keep that restriction in mind before planning API calls around it.

Knowing that a model is previous generation does not reveal its support status. For that, consult "Model deprecations, lifecycle states, and support" in the MongoDB documentation, which states each model's lifecycle status and its recommended replacement.